**Literal comparison in Claude Code `Tool(param:value)` rules**

For a `Tool(param:value)` deny or ask rule, Claude Code compares the value against the literal input Claude sends, before any normalization. As a result, `Agent(model:opus)` matches the alias `opus` but not a full model ID. A `Skill(skill:<name>)` deny rule works differently: it matches the skill under any of its names, such as its alias or display name.